A university IT developer has a Windows lecture app and wants its log to show when a session's recording to the cloud changes state. He is also looking for the hook related to a customized layout for recordings made locally.

Both are in the `MeetingRecordingCtrlEventListener` template from the Windows Meeting SDK reference of the partner-built Zoom plugin, found in Anthropic's knowledge-work-plugins repository. `onCloudRecordingStatus` reports cloud recording status using the same `RecordingStatus` type as `onRecordingStatus`, but it prints the value without a switch. `onCustomizedLocalRecordingSourceNotification` concerns customized local recording sources and receives a layout helper pointer:

```cpp
void MeetingRecordingCtrlEventListener::onCloudRecordingStatus(RecordingStatus status) {
    std::cout << "Cloud recording status: " << status << std::endl;
}

void MeetingRecordingCtrlEventListener::onCustomizedLocalRecordingSourceNotification(
    ICustomizedLocalRecordingLayoutHelper* layout_helper) {
    std::cout << "Customized local recording source notification" << std::endl;
}
```

The template does not use `layout_helper`; it prints a message and nothing more, so any layout handling is code he writes himself.